**Q: There seem to be two builders involved in Java's auto-looping tool helper. Which one gets the tool, and which gets the loop limit?**

The Claude API's Java SDK nests them. The inner `MessageCreateParams` builder describes the first request: model, token limit, user message, and tools through `addTool`. The outer `ToolRunnerCreateParams` builder receives that request via `initialMessageParams` and sets the loop bound with `maxIterations`. Passing the result to `client.beta().messages().toolRunner(...)` returns a `BetaToolRunner`, the beta helper that runs Claude's tool calls for you. Iterate over it with an ordinary for-each loop. Here, Claude Opus 5.6 gets a `getWeather` tool defined elsewhere:

```java
BetaToolRunner runner = client.beta()
    .messages()
    .toolRunner(ToolRunnerCreateParams.builder()
        .initialMessageParams(MessageCreateParams.builder()
            .model(Model.CLAUDE_OPUS_5_6)
            .maxTokens(1024)
            .addUserMessage("What's the weather in Seattle?")
            .addTool(getWeather)
            .build())
        .maxIterations(10L)
        .build());

for (BetaMessage message : runner) {
    // Read each response here.
}
```